**Can I backfill a cost code onto usage that already happened in a claude.ai project?**

No. In Claude Enterprise, usage in a project counts toward the value that the project had when the usage occurred. A project tag, which pairs a tag key such as `cost_code` with a value such as `CC-2075`, counts in reports only from the time you set it.

Two gaps follow from that rule. Usage from before the tag was first set isn't counted under it. Usage from a period after the tag was removed stays untagged too, and setting the tag again later doesn't reclaim it.

Tag each project before work starts in it, and avoid leaving an active project without a value for a tag key you report on. The Admin API for setting project tags is in beta.